**My custom tool places orders. How do I guard against double execution with async tools in Managed Agents?**

*I run whatever the idle event lists as waiting.*

Keep your own record of the calls you have executed. In a Claude Managed Agents (beta) session with async tools, the agent can continue while a call waits for your answer, and several `session.status_idle` events can name the same call in `stop_reason.event_ids`. Each call should run once, however often it is listed. A set of event IDs does the job in Python, with `call_tool` as your own function and `event` an allowed `agent.custom_tool_use`:

```python
if event.id not in executed_ids:
    executed_ids.add(event.id)
    output = call_tool(event.name, event.input)
```

It also helps to answer each call when its own event arrives, because the idle event can come late or never.